**Reading a Claude model ID on Amazon Bedrock**

*From a reviewer looking at a config file:* One service uses `jp.` in front of its Claude model ID, another uses `global.`. Are these separate models, or language variants?

Neither. On Amazon Bedrock's `bedrock-runtime` endpoint, the part before the base model ID decides how the request is routed. `global` selects the global endpoint, which routes dynamically for maximum availability. Any other prefix selects a regional endpoint and is named for a geography: `jp` stands for Japan and `au` for Australia. Models differ in which endpoint types they offer, so confirm that your model takes a given prefix before you put it in the config. With a regional prefix, send the request to an AWS region that the prefix covers, such as `ap-southeast-2` for `au.`.